**Q: I already use Claude most days and keep an eye on how much of my allowance is left. If I start building decks with Claude for PowerPoint, am I correct that it runs on the account I have now and falls under the same limits?**

You are correct on both points. Anthropic's changelog states that Claude for PowerPoint "uses your existing Claude account and its usage limits." The account that you already have is the one that Claude for PowerPoint works with, and the usage limits of that account are the ones that apply when Claude builds your slides. Claude for PowerPoint is generally available on Pro, Max, Team, and Enterprise plans, in supported versions of PowerPoint on the web, Windows, and Mac.